A help-desk technician at a logistics firm gets calls from staff who can't enter partner meetings through a browser tool the company built. He wants to know which failures need an administrator and which the caller can work around.

The error-code reference for the Zoom Meeting SDK for Web, in the Zoom plugin for Claude from Anthropic's knowledge-work-plugins repository, lists these platform restrictions:

- `3603` NOT_SUPPORT_WEBCLIENT: web join is not allowed, and an admin must enable the web client.
- `3608` TSP_NOT_SUPPORT: TSP audio is not supported on web, so use computer audio or phone.
- `3611` USE_DESKTOP_OR_MOBILE: browser join is disabled, so use the Zoom desktop or mobile app.
- `3620` EMAIL_BLOCKED: the email is blocked by an admin, so contact the account administrator.
- `3621` NO_RESPONSE_FROM_WEB: the server timed out, so retry the request.

He escalates `3603` and `3620`, and talks callers through the other three.